**Q: When does Claude Approvals run a classifier? And I figured the runs were free since we already pay for our plan. Right?**

They aren't free: each classifier run that calls a model is billed to your organization's usage credits.

As for timing, a classifier is a question about the change that a rule in `.claude/approvals.yml` names, and Claude Approvals runs it on a pull request. One example of a trigger is a pull request that opens ready for review and changes a file matched by the rule naming the classifier. So if a rule names `repo/change_risk` and such a pull request touches that rule's files, the classifier runs and the model call is billed. Claude Approvals is in public beta for organizations on Team and Enterprise plans.